Whether traffic goes through Amazon Bedrock, Amazon Bedrock (bedrock-runtime), Claude Models on Google Cloud (Google managed or Anthropic managed), Microsoft Foundry, Claude Platform on AWS or the Claude API itself, one stable feature decides if returned reasoning from earlier turns is usable. It covers `claude-haiku-5-5`, `claude-sonnet-5-5`, `claude-sonnet-5-6`, `claude-opus-5-5`, `claude-opus-5-6`, `claude-mythos-5-1`, `claude-mythos-5-2`, `claude-fable-5-1` and `claude-fable-5-2`. That feature's name is preserved thinking.